A computer science student has been assigned to build a small video-call window on Windows and faces a long list of documents without knowing which to open first.

For newcomers to the Zoom Video SDK for Windows, the `video-sdk/windows` skill in the Zoom plugin for Claude sets out a reading path of four guides, in this order:

1. SDK Architecture Pattern, described as a universal 3-step pattern for any feature.
2. Session Join Pattern, with complete working code to join a session.
3. Windows Message Loop, marked critical, which fixes callbacks not firing.
4. Video Rendering, which displays video with the Canvas API.

Following that order, the student learns the general pattern, gets a session joined, makes sure SDK callbacks arrive, and only then puts video on screen. The files sit under `concepts/`, `examples/` and `troubleshooting/` in the skill's folder.